# Decision guide: keeping review material longer on Amazon S3

Files in an Enterprise Frontier Safeguards (beta) Case bucket expire on two very different schedules, and the right way to keep one depends on its kind. The details below apply to Amazon S3.

**Is it a Safety Case, a Safety Notice or your response file?**
These live under `review-cases/`, `review-notices/` and `review-responses/` and last 2,555 days, about 7 years, by default. If that is enough, do nothing. To go beyond it, set `ReviewExpiryDays` (CloudFormation) or `review_expiry_days` (Terraform) when deploying the setup file. A file of these kinds that expires, is replaced or is deleted then remains as a noncurrent version for up to that number of days. After deployment, the setup file asks you to change no bucket configuration other than `ReviewExpiryDays`.

**Is it a Transcript?**
A Transcript is the readable copy of a message in a Safety Case, stored under `transcripts/flagged/`. It expires after up to 30 days. Copy the ones you need to other storage before then.

**Would editing the lifecycle rules be quicker?**
Don't edit them directly. Removing a required rule or adding an expiry rule makes the bucket fail **Test setup** or a later check.

**Who can make the Transcript copies?**
Someone with reviewer access. Anthropic recommends splitting access by prefix so that alert triage staff don't see prompts and responses. Reading Transcripts takes `s3:GetObject` on `transcripts/flagged/`, `kms:Decrypt` on the bucket's key, and `s3:ListBucket` on the bucket, restricted to that prefix through an `s3:prefix` condition. The restriction matters because the remainder of `transcripts/` can hold requests that lead to no Safety Case. The extra permissions for writing responses, `s3:PutObject` on `review-responses/*` and `kms:GenerateDataKey` on the key, are a separate grant.